**Streaming + tracing: when does the span close, and where do my per-chunk spans go?**

For a streamed Claude request, the Anthropic SDK ends its `anthropic.messages.create` OpenTelemetry span at one of two moments: your code reads the stream to the end, or your code closes it. Suppose a user cancels halfway through a reply and you stop reading. Close the stream at that point, or the span stays open.

Any span you start during the read becomes a sibling of the SDK span, at the same level in the trace, and not a child of it. To keep them together, open one span of your own before making the call and end it after the read loop finishes. The SDK span and your per-chunk spans then sit under that parent.